Ten minutes is all the admin has once the Anthropic Verification Portal opens during setup of Amazon Bedrock zero data retention (ZDR) for your customers. An existing browser login doesn't remove the need to sign in to the selected organization, and an existing link to that organization doesn't remove the need to link the AWS account again. Should the portal ask what the account is used for, the answer is **Customer use**. The remaining task, skipped when the company has already done it, is accepting the **Platform Zero Data Retention terms**.